**Confused: is `cache_control` sent once or on every request of a message thread?**

That depends on where it sits. Message threads, a beta Messages API feature where later requests send only the new messages, treat the two placements differently:

- **On `system` or `tools`:** it travels with those fields, so it appears in the create request only. Continue requests leave `system` and `tools` out entirely.
- **At the top level of the request:** it is a fixed field and needs the same value on every request of the thread. Changing it returns a 400 `thread_fingerprint_mismatch`.

To use a different top-level value, start a new thread with a create request holding the full conversation. A thread caches nothing on your behalf; the cache breakpoints remain your choice.